`pinterest-ads-catalog-shopping` is the Shopping-related skill in Pinterest Ads Optimizer - Automations.app, a plugin of 12 read-only Pinterest Ads skills listed in the Claude marketplace. According to the listing, it reviews three things: Pinterest Catalogs, product groups and Shopping ads. The aim of the review is to find practical feed or merchandising fixes.